Keeping buckets and an encryption key in one Google Cloud project while another project calls Claude is allowed for a company offering Enterprise Frontier Safeguards (EFS) to its customers. EFS on Claude models on Google Cloud (Google managed) is in beta. In a layout like that, both projects must be linked in Anthropic's Verification Portal. Two checks come before linking. A project in use by a second Anthropic organization of yours calls for asking the account team, and one with live production traffic shouldn't be chosen at all, as setup can cause its requests to be refused.